**`GIT_ALLOW_PROTOCOL` and git in self-hosted runner lifecycle hooks**

`GIT_ALLOW_PROTOCOL` became a requirement for certain git remotes on the Claude Code self-hosted runner in version 2.1.280 (September 22, 2026). When git runs in the runner's lifecycle hooks, local-path remotes and `git://` remotes need it. The same change made git in those lifecycle hooks ignore hook folders and programs that are named in the runner's shared git files.